**Q: Our checkout hook on a Claude Code self-hosted runner takes about 45 minutes. After updating, session setup fails. What changed?**

A default timeout was introduced. Claude Code 2.1.307 changed the self-hosted runner so that checkout hooks are stopped after 30 minutes by default, and stopping the hook fails the session's setup. A 45-minute hook runs past that limit.

The flag that controls it is `--checkout-hook-timeout-min`. For a hook that needs longer than 30 minutes, the Claude Code changelog gives two remedies: raise the value of `--checkout-hook-timeout-min`, or set it to `0`. In your case, raising it means choosing a value above the 45 minutes that the hook takes. Hooks that finish within 30 minutes need no change.